An independent advisor is preparing a review for a family whose private funds were bought over the years through different channels. She isn't sure which system holds what, and she worries that checking only one will miss a position.

The alts-brief skill in Claude for Financial Advisors, Anthropic's plugin for Claude Cowork (GitHub repository anthropics/claude-for-financial-advisors), is written for this case. Its Step 1 gathers the client's alternative-investments book from three platforms: iCapital, Addepar and CAIS. The skill sends a read, meaning a data pull for that client, to every one of them and uses each that returns data. The reason is that alternative investments can come from any of these platforms, and some households hold funds on more than one. She does not have to pick an alts platform first, because the skill treats this step as a defined route and not as a question for the advisor.